Devi, a graduate student building a data pipeline, is writing her first Claude Code rules and dislikes regular expressions. She wonders whether every check has to be one, and how she would test for text that is missing.

In the hookify plugin from Anthropic's claude-plugins-official repository, each condition in a rule has an `operator`, which decides how a field is compared with the pattern. Six are supported:

- `regex_match`: the pattern must match; this is the most common operator.
- `contains`: the string must contain the pattern.
- `equals`: the string must be an exact match.
- `not_contains`: the string must not contain the pattern.
- `starts_with`: the string starts with the pattern.
- `ends_with`: the string ends with the pattern.

For a plain word, Devi can skip regex syntax, as in this condition from hookify's README:

```yaml
  - field: new_text
    operator: contains
    pattern: KEY
```

For absence, she uses `not_contains`.